**Q: What does `ant apply` actually do with webhook-demo.md?**

For the webhook-demo agent in the anthropics/claude-quickstarts repository, the `ant` CLI's `apply` command splits the file `agents/webhook-demo.md` into two parts. The frontmatter, the block between the `---` lines at the top, is sent as the agent's configuration. Everything written below the frontmatter is sent as the system prompt. After that, `ant apply` records the agent's ID and version in `claude-lock.json`. You run it from the `managed-agents/self-hosted-sandboxes/webhook-demo` directory:

```sh
ant apply .
```

The command shows its plan first and creates the resources once you approve. The quickstart's README asks for version 2.0 or later of the `ant` CLI.